**My OIDC library generates a `nonce` automatically for Claude sign-in. Can I ignore the value when the token comes back?**

No. Once your app sends a `nonce`, it has to check it. In signing in with Claude (beta), the `nonce` is a random value that goes in the authorization request, and `auth.claude.com` returns it in the ID token. Compare the returned value with the one that was sent, or confirm that your library makes this check for you.

The parameter itself is recommended, not required, so a request without one is allowed. When you do include it, keep it within the limit of 512 characters, which is worth verifying if the library builds long values.